**Reading a feature's gate: beta header, access request, or nothing at all**

A beta header is a dated string sent with a Claude API request to switch on an early feature. Features differ in whether they need one, and changes from April and May 2026 show four patterns.

*A header of its own.* Task budgets launched in beta on Claude Opus 4.7 on April 16, 2026, and required `task-budgets-2026-03-13`. A task budget is an advisory token allowance for a whole agentic loop: thinking, tool calls, tool results and output. Opus 4.7 sees a running countdown, prioritizes its work by it, and finishes gracefully as the allowance is used up.

*A shared header.* Multiagent orchestration and Outcomes entered beta on May 6, 2026 under `managed-agents-2026-04-01`, the standard header of Claude Managed Agents, Anthropic's fully managed agent harness.

*A header plus an access request.* Dreams for Claude Managed Agents arrived on May 6, 2026 as a research preview. Developers had to request access, and `dreaming-2026-04-21` gated the endpoints. A dream reads a memory store together with past session transcripts and writes a reorganized output store that merges duplicates, replaces stale entries and surfaces new insights.

*No header.* The `xhigh` effort level, added on Claude Opus 4.7 on April 16, 2026, needed none. It falls between `high` and `max` and is tuned for agentic and coding tasks that run over 30 minutes with token budgets in the millions.

Headers can also stop working. On April 30, 2026, the 1M token context beta `context-1m-2025-08-07` was retired for Claude Sonnet 4.5 and Claude Sonnet 4. The header lost all effect on those two models, and requests beyond their standard 200k-token window returned an error. Claude Sonnet 4.6 and Claude Opus 4.6 included the 1M window at standard pricing without a header.